**Agents that drop tools or clear results on Claude Sonnet 5.6**

Agent code needs attention when it moves to Claude Sonnet 5.6 on the Messages API. If it began on Claude Haiku 4.5, Sonnet 4, or Sonnet 4.5, review its tool input parsing and strip unneeded beta headers, for example `interleaved-thinking-2025-05-14`. From any model, an agent that clears tool results should be tested on Claude Sonnet 5.6. An agent that takes a tool away partway through a conversation should do so with `tool_removal` blocks.